**Migration guide: retiring a hand-maintained file of Claude rate limits**

Hardcoded limits drift when Anthropic adjusts them. These steps replace such a file with live reads from Claude Platform's Rate Limits API, using the Python SDK and an Admin API key in `ANTHROPIC_API_KEY`.

**Step 1: print what the organization has today.** The iterator fetches additional pages on its own.

```python
import anthropic

client = anthropic.Anthropic()

for entry in client.organization.rate_limits.list():
    models = f" ({', '.join(entry.models)})" if entry.models else ""
    print(f"{entry.group.type}{models}")
    for limit in entry.limits:
        print(f"  {limit.type}: {limit.value}")
```

**Step 2: allow more than one row layout.** In the sample response, `model_group` entries carry `requests_per_minute`, `input_tokens_per_minute` and `output_tokens_per_minute`. The `batch` entry is different, with `"models": null` and one limiter, `enqueued_batch_requests`. The `if entry.models` guard keeps the join from running on that null.

**Step 3: merge rows that share a limit.** A file with one row per model hides the fact that several models count against one group. Take membership from `models`, because `display_name` may leave models out. The sample entry labeled "Claude Opus 5.5" includes `claude-opus-5-6` along with `claude-opus-5-5`. The one labeled "Claude Opus 4.x" holds five strings: `claude-opus-4-5`, `claude-opus-4-5-20251101`, `claude-opus-4-6`, `claude-opus-4-7` and `claude-opus-4-8`.

**Step 4: check each model string from the old file.** Pass it, whether an ID or an alias, as `model`:

```python
client.organization.rate_limits.list(model="claude-opus-5-6")
```

Only the entry containing that string comes back. Models that the organization can access always match their group, and a string that matches no group produces a 404 error, which flags that row for review.